# Worked example: a claim status panel goes through Claude's review

A pull request (PR) adds a claim status panel to an insurer's customer portal. Behind the portal's backend sits `claims-core`, an older internal system. Like every PR in the repository, this one gets the same review passes from Claude, and the check run lists the findings by severity, location and issue:

| Severity | File:Line | Issue |
|---|---|---|
| Important | `portal/src/claims/StatusPanel.tsx:22` | Compliance: the panel fetches on every render; `plan.md` says it must cache, because `claims-core` allows 50 requests a second |
| Important | `claims-api/routes/status.py:31` | Security: the error path logs the whole `claims-core` response, which includes `policy_holder_name` |
| Nit | `claims-api/tests/test_status.py:8` | Bugs: no test covers a paid claim with no expected date |

The caching finding exists only because the compliance pass read the committed implementation plan, `plan.md`. Someone reading just the diff would not have had it open.

This repository runs the claude-code-action in its own CI, so the author tags `@claude` on the review comment about logging. Claude addresses it and pushes the fix, and the thread now shows the request alongside the change. Under the managed Code Review service the available comment is `@claude review`, which asks for a fresh review instead of a fix.

Suppose an earlier review had already flagged logging a whole response. Since this is the second occurrence, the correction goes into `CLAUDE.md` as part of this review. Review reads `CLAUDE.md`, so the mistake is caught from the next PR onwards. The review also flags any change that has left `CLAUDE.md` outdated.

The human reviewer is left to judge intent and risk: does the panel do what the plan intended, and is the risk acceptable?